Keeping a record next to its sources is the job of interactive cards for cases and for firms, and saving a useful item is handled through a bookmark permission that is optional. Both features appear in the Claude marketplace listing for the Ex Parte connector, which brings U.S. patent-litigation research into Claude for holders of an Ex Parte Enterprise account.